No complex system needs to be built or bought to keep an asset map current: a cloud object store, git repository or database already in use can hold it. Agents keep it accurate by reconciling cloud accounts, identity providers, endpoint detection and response (EDR) data, network scans and code repositories, and by folding in lessons from investigations. Since the map could guide an attacker's next move, read access should be limited, and a versioned backup copy belongs outside core infrastructure. This is Michael Moore's advice for the evergreen estate map in Anthropic's "Seven security projects for defenders to start now."